The OTLP/HTTP endpoint of a Claude API OpenTelemetry destination is the address that receives spans from the API. It must accept protobuf encoding at an HTTPS URL on port 443. An OpenTelemetry Collector doesn't meet the port requirement by default, because its OTLP/HTTP receiver listens on port 4318. To use a Collector, set it to accept HTTPS on port 443, or put a load balancer or reverse proxy in front of it.